Marcus, a backend developer, watches a practice agent give an answer he did not expect. He suspects the model is receiving more, or less, than he thinks, and he considers scattering print statements through the project to see what actually goes out.

In the Agent SDK Workshop (anthropics/agent-sdk-workshop), which teaches the Claude Agent SDK for Python, a flag on the demo command gives him that view:

```bash
./workshop demo
./workshop demo --show-prompt
```

The first line runs the guided demo agent, the single agent that Part 1 of the workshop improves over four stages. The second line, with `--show-prompt`, shows the full context that the SDK is sending to the model. Marcus can read that context directly and compare it with what he assumed the model had. On Windows, both commands take a `python` prefix, as in `python workshop demo`.